**Our app runs on Vercel with a Supabase backend, and a few services sit on AWS. Would Sazabi be able to take logs from all of that?**

All three are among the log sources named for Sazabi, the AI-native observability and security platform that has a connector for Claude. According to its Claude marketplace listing, Sazabi connects to 80+ log sources. The six that the listing names as examples are Vercel, AWS, GCP, Cloudflare, Supabase and OpenTelemetry. Those six are only part of the 80+ total, so a service missing from that short list is not necessarily unsupported. The figure of 80+ is the listing's own claim.